Pieces come out of the kiln, and a pottery studio's Go app has Claude email their makers after the studio manager agrees. The developer wonders what the function should hand back when the manager declines, when sending fails, and when all goes well.

A handler for the Claude API Go SDK's beta tool runner (`toolrunner` package) returns the pair `(anthropic.BetaToolResultBlockParamContentUnion, error)`. A denial and a failed send look alike: an empty union plus a non-nil error. Success fills `OfText` and returns `nil`.

```go
if !approved(input.To) {
    return anthropic.BetaToolResultBlockParamContentUnion{}, fmt.Errorf("denied by the user: %s", input.To)
}
if err := sendEmail(input.To); err != nil {
    return anthropic.BetaToolResultBlockParamContentUnion{}, err
}
return anthropic.BetaToolResultBlockParamContentUnion{
    OfText: &anthropic.BetaTextBlockParam{Text: "sent to " + input.To},
}, nil
```

The denial reaches Claude as a `tool_result` with `is_error: true`. `approved` and `sendEmail` are the studio's own functions, and `approved` must be safe to call in parallel.